A firsthand account of how a large fund manager deployed AI and measured its impact is available in an Anthropic webinar that can be watched on demand. The account comes from Norges Bank Investment Management (NBIM), manager of the world's largest sovereign wealth fund, and is paired with technical perspectives from Anthropic and AWS. Its full title is "Transforming the world's largest sovereign wealth fund with Agentic AI: NBIM's journey with Anthropic and AWS."